# Choosing `output_behavior` for a dream: new store or in place

A dream, created with the Claude API's beta endpoint `POST /v1/dreams` (header `anthropic-beta: dreaming-2026-04-21`, research preview), reads a memory store and past sessions and writes a reorganized version of the store. The optional `output_behavior` parameter decides where that version goes.

| | `create_new` | `update_existing` |
|---|---|---|
| Default | Yes | No |
| Result written to | A new memory store in the same workspace, starting as a copy of the input | The input memory store |
| Input store changed | No | Yes |
| ID reported in `outputs` | The new store | The input store |

**Pick `create_new`** when the original should stay as it is, for example to compare it with the result. Leaving out `output_behavior` selects it.

**Pick `update_existing`** when the reorganized memory should live under the existing ID:

```json
"output_behavior": {
  "type": "update_existing",
  "memory_store_id": "memstore_..."
}
```

Three conditions come with this choice. The `memory_store_id` must name the same store as the `memory_store` entry of `inputs`. The credential must be allowed to write memory stores, or the request returns a 403 error. And while another `update_existing` dream on that store hasn't fully stopped, the request returns a 409 error.

Some rules hold under both options. The input memory store must be in the dream's workspace and must not be archived. The `outputs` field becomes a one-item array naming the result store, but it is empty during `pending` and briefly after `running` begins, and it can remain empty if the dream fails or is canceled before then. The store holds the complete result only once `status` is `completed`.